**Our marketing team is picky about colors and fonts. Someone told me Claude can be handed our brand assets so the decks it makes in Claude Desktop on 3P actually look like ours. Is that true?**

Yes. For Design and Slides, the features for making designs and slide decks in Claude Desktop on third-party (3P), you can give Claude a design system. A design system here is a folder containing your brand's colors, type, logos, and rules. Anthropic describes its purpose as making your designs and decks follow your brand. An admin can share one with the organization as a plugin, or a user can add one personally in Settings > Design systems.